Amara supervises a support desk for a point-of-sale software company. Her agents hear suggestions from shop owners all day, and she wonders whether an AI assistant could record them, look them up later and tie batches of them to planned work.

The company's product team uses Craft.io, a product management platform with an MCP (Model Context Protocol) server for Claude. According to its Claude marketplace listing, the server's tools for customer feedback include:

```
create_feedback
get_feedback_item
list_feedback_items
add_feedback_comment
bulk_update_feedback_items
bulk_manage_feedback_connections
```

Going by the names, `create_feedback` matches recording a suggestion, while `get_feedback_item` and `list_feedback_items` match looking suggestions up. `add_feedback_comment` and `bulk_update_feedback_items` concern comments and batch updates. For tying suggestions to work, the listing's feedback triage capability describes connecting insights directly to work items, and the tool list includes `bulk_manage_feedback_connections`.